**Runbook: finishing a long answer after a timeout on Claude 4.5**

Scope: a Messages API stream on a Claude 4.5 or earlier model, such as `claude-opus-4-5-20251101`, that stopped early because of a network problem, a timeout or some other error. Resuming picks up at the break, so the response does not have to be processed again in full.

**Step 1. Save what arrived.** Keep all content received successfully before the failure. This is the partial response.

**Step 2. Check the exceptions.** If the request used structured outputs or strict tools, throw the partial output away and send the request again. Tool use and thinking blocks cannot be partially recovered, so resume from the most recent text block.

**Step 3. Build a new request.** The saved content becomes the opening of a new assistant message.

**Step 4. Stream it.** The remainder of the answer arrives from the point of interruption. With the Python SDK:

```python
import anthropic

client = anthropic.Anthropic()
partial = "A caching layer has three jobs. The first"  # saved in step 1

with client.messages.stream(
    model="claude-opus-4-5-20251101",
    max_tokens=1024,
    messages=[
        {"role": "user", "content": "Explain what a caching layer does."},
        {"role": "assistant", "content": partial},
    ],
) as stream:
    for text in stream.text_stream:
        print(text, end="", flush=True)
```

**When the model is Claude 4.6 or later**, step 3 changes. Place the partial response in a user message together with an instruction to carry on, for example: "Your previous response was interrupted and ended with [previous_response]. Continue from where you left off." The other steps stay the same.